**The `mcp_server_updated` activity**

`mcp_server_updated` is the `type` of the `McpServerUpdated` object in the Claude Compliance API activity feed, which `GET /v1/compliance/activities` returns. The activity records that an MCP server's configuration was updated. It carries an `actor` field along with the strings `mcp_server_id` and `mcp_server_name`, which identify the MCP server involved.

```json
{
  "type": "mcp_server_updated"
}
```